Damaged files, unlabeled old Office files, and, when no label is readable, encrypted newer Office files and PDFs locked by a password or key all present a tradeoff for a label rule in Claude Enterprise Inference hooks (file checks, beta). Denying their shared answer refuses them all. Allowing it gives people a way past the rule, since encrypting a file, for example, can produce that answer. The AI security server sees it as `sensitivity_labels.type` equal to `unreadable`: the file could carry a Microsoft Purview label, yet Anthropic read none.